**Leaf version byte**

The leaf version is byte one of a leaf entry, the record of an event in the Access Transparency transparency log (beta). It names the set of fields the leaf commits to. A single organization's log may mix several versions, and you do not have to record which event uses which. A verifier rebuilds the candidate entries for an event and accepts the event when its inclusion proof matches one of them. The requirement on your side is an `axt-verify` release that rebuilds the newest version your log writes.